# Troubleshooting: something stopped in Claude Code 2.1.335

These entries cover behavior introduced by Claude Code 2.1.335 on December 3, 2026.

**Symptom: a turn ended early and nobody knows why.**
Use the `Interrupt` hook event, which this release added. It fires when a turn is interrupted and identifies the cause as a person, another session or the system.

**Symptom: a mod sees a Stop but needs its origin.**
A mod is an extension that registers hooks with `on()`. Read `source` and `via` on the `session.stop` mod event; these fields were added to say who sent the Stop and how it arrived. If the mod should listen only in some circumstances, it can call `on()` within its `session.start` hook, an ability added so that registration can follow from a fetch or an MCP call.

**Symptom: a local MCP server no longer runs on a work account.**
Ask whether the organization is managed in Anthropic's Enterprise Admin Console and whether "Allow local MCP servers" is off. In that case 2.1.335 made Claude Code stop local servers, apart from those that an admin's allowlist names.

**Symptom: a computer use approval is gone.**
Compare the elapsed time with the limits set in this release. Approvals end after 2 hours without computer use, or after 30 minutes for the clipboard and system shortcuts, and in every case 24 hours after you approve. After a 45-minute break, a clipboard approval has ended while the 2-hour idle limit has not been reached.